**Briefing for administrators: managed settings and permissions in Claude Code 2.1.331**

Four items in the Claude Code 2.1.331 changelog matter to people who manage Claude Code, Anthropic's agentic coding tool, on behalf of an organization.

**Check the Windows registry before upgrading.** Version 2.1.331 changed how Claude Code starts on Windows when managed settings are stored in the registry. The changelog advises reviewing those settings before the upgrade for two reasons. A policy under `HKLM` (the machine-wide registry hive) outranks `managed-settings.json`, and a broken value can stop Claude Code from starting.

**Plan for marketplace auto-updates.** This item is an announcement, and the behavior did not change in 2.1.331 itself. In a future release, on or after November 30, 2026, plugin marketplaces listed in managed `extraKnownMarketplaces` will auto-update by default. A marketplace is opted out by adding this to its own entry:

```json
"autoUpdate": false
```

**Expect shorter permission cards in VS Code.** A permission card is the prompt in the VS Code extension that asks the user to approve an action. When `allowManagedPermissionRulesOnly` is set and a card would otherwise offer an allow rule, the card now shows only Yes and No. On those cards, key 2 now answers No.

**Review hooks that request a retry.** A `PermissionDenied` hook can return `retry: true` for a call that was refused. Release 2.1.331 changed the message this passes to Claude: the refused call is to be made again only if the user asked for that call.

Of the four, the registry review is the one to finish before installing 2.1.331, while the marketplace default arrives no earlier than November 30, 2026.